**Choosing how to build a skill for Claude**

Someone who wants Claude to learn a repeatable workflow has a choice of starting points. They may explain the goal in their own words and let Claude assist with the building, or author the instructions themselves. When the workflow is complex, Anthropic's December 18, 2025 announcement points to two other methods for making the skill: uploading skill folders, or turning to the skill-creator.